**Experienced API user here. Unfinished turn, nothing valid to resume with. What does each recovery path cost me?**

Resumable Messages (Claude API beta) leaves you three paths when no usable token exists:

1. **Retry.** Resend an earlier resuming request with its own token and blocks, and discard the later responses. This works only until that token expires, and server tools can run again.
2. **Start again.** Send the request without a token and without the turn's blocks. The turn's output comes off your display.
3. **Ask Claude to continue.** Prepare the turn's blocks first, then send a `user` message after the complete blocks. Claude doesn't see the incomplete block unless you copy its text.

A stop of `end_turn` or `tool_use` isn't covered by this list; each has its own steps.